An associate inherits a colleague's caseload on a Monday morning. Before his first client call he needs to know where one matter stands, what is due soon, when he has to be in court, and what the filed documents say.

The 8am MyCase plugin for Claude covers each of these. It connects Claude to MyCase, 8am's legal practice management software, and lets attorneys and staff ask in plain language to look up a matter, summarize a case, check tasks and deadlines, review the calendar, and find and read case documents. He signs in with his own MyCase account and types his questions as ordinary sentences: a summary of the matter first, then its deadlines, then a document he wants read. Claude sees only what his MyCase user can see, and document text extraction and content search depend on his firm's MyCase plan.